The tenant in Claude for Government is the highest level of the deployment hierarchy, above organizations and users. It represents the agency's overall deployment as one whole. Management of the tenant belongs to a short list of people known as tenant administrators. Organizations, which are groups of users with shared seats and policies, sit beneath the tenant.